A Business Associate Agreement (BAA) with a cloud provider does not lift the restriction that Enterprise Frontier Safeguards (EFS) places on protected health information (PHI). On Google Cloud's Agent Platform, EFS is a beta feature that holds encrypted copies of covered prompts and responses in the customer's Cloud Storage buckets. Any traffic that includes PHI must not use it, whether or not such an agreement with the cloud provider exists.